Someone writing an eval from scratch for a Claude API application needs a standard to build to, while someone handed a finished eval needs a way to confirm it is trustworthy before extending it. One list covers both situations. In the first, its items are met from the start by the case set, the grader and the runner. In the second, the items are verified against what already exists, ahead of any further work. That dual-purpose list is the eval health checklist.